Disabling a CMEK key ends Anthropic's ability to decrypt the data it protects, with a delay of up to about an hour. CMEK, customer-managed encryption keys, is the feature that encrypts certain data at rest stored by Claude with a key in the customer's own AWS KMS, Google Cloud KMS, or Azure Key Vault. Within about an hour of the customer disabling that key, Anthropic can no longer decrypt the protected data.